`meetingStore` is the single in-memory `Map` that both the REST path and the webhook path use in the Zoom plugin's chaining example. A meeting created through REST is saved with status `scheduled` and zero participants. If a webhook event names a meeting ID that the store does not yet contain, an entry with status `unknown` is created for it.

```js
// REST path
meetingStore.set(String(data.id), { status: 'scheduled', topic: data.topic, participants: 0 });

// webhook path
if (id && !meetingStore.has(id)) meetingStore.set(id, { status: 'unknown', participants: 0 });
```